# What the Launch Radar template supplies and what a team adds

Launch Radar is a Claude Managed Agent template in Anthropic's claude-for-legal GitHub repository. It scans a product team's launch tracker (Jira, Linear or Asana) on a schedule and writes a weekly radar memo about launches that will likely need legal review. Its README draws a line between what the template delivers and what the deploying team still has to do.

| Supplied by the template | Left to the team |
|---|---|
| A working manifest | Pointing the agent at the team's tracker |
| A security-tiered pipeline | Loading the risk calibration |
| A memo that cites every launch back to its tracker URL | Setting the cadence |
| A handoff path to the full `launch-review` skill | Running an evaluation |
| | Having the product counsel review the first few outputs |

The four supplied items do not add up to a production-ready agent. The README says so directly and lists the right-hand steps as things to complete before trusting the agent. The last step has a specific shape: the product counsel compares the agent's early outputs with their own read of the same tickets.

Two of the supplied items have more detail behind them. The pipeline is tiered because tracker tickets are untrusted input: only the `tracker-reader` worker touches tracker content, and `memo-writer` is the only worker with Write. The handoff applies when a launch needs a full legal review memo rather than a radar entry. In that case the orchestrator emits a `handoff_request` for the `launch-review` skill, which runs in a fresh session, and does not draft the memo inline.